**Planning memo: Security posture access for two claude.ai organizations under one parent**

To: workspace administrators
Subject: who gets the Security posture page in North and South

Both organizations must be set up separately. A role gives access to the Security posture page only when the member holds it in that organization, so roles held in our parent organization count for neither. Please also confirm that Security posture is available to each organization, because no role opens the page otherwise. Members left without qualifying access will not see the page at all.

**North.** Its custom roles have the **Security posture** row. Go to **Organization settings**, open Roles settings (https://claude.ai/admin-settings/roles), and find the row on the role's **Admin permissions** tab, which also holds the **Owner access** row. Choose **Can view** or **Can manage**, then assign the role to a group from that same page. The members concerned need the role type **Custom** on the Members page.

**South.** It is on a HIPAA-ready Enterprise plan, where the **Security posture** row is not available. Without the row, the only routes to the page are **Owner**, **Primary owner**, and a custom role with **Owner access**. North's view-only arrangement cannot be copied there.

**If North's page gets turned off.** Members whose only access comes from the **Security posture** row will have no **Turn on** button. They will see a notice asking them to contact an organization owner. Tell them that the list of people who can help is wider than that wording: North's Primary owner can turn the page on, and so can a North member whose custom role has **Owner access**.